Two teams at a Claude Enterprise retailer poll Claude's catalog of company add-ons. One feeds a dashboard, and the other runs automated checks before each release. Each team uses its own key and assumes that it has a full request allowance to itself.

Both are drawing on one allowance. The List Plugins endpoint of the Claude API, `GET /v1/organizations/plugins`, is rate limited to 300 requests per minute for the organization in which the key was created. If a key has no organization of its own, the limit applies to the parent organization. All Plugins API `GET` requests and validation requests share those 300 requests, so the dashboard's listing calls and the release team's validation calls add up. The teams should plan their combined traffic to stay within 300 per minute.

The Plugins API is not offered to Claude Platform (Claude Console) organizations or organizations with HIPAA readiness enabled.